**Any traps when restarting a Claude message thread from a compaction block? I use the SDK thread helper and don't want to lose the user's last question.**

Two checks protect you. With message threads (beta), compaction at a token threshold is available on the Claude API, Claude Platform on AWS, and Claude in Microsoft Foundry. To continue from the summary alone, start a new thread from the helper's params, with `messages` set to a single `assistant` message that holds only the `compaction` block.

Before you do, confirm that the block's `content` is not `null`. Then look at `stop_reason`: if it's `"refusal"`, the helper has taken back the messages you gave to that call, including the user's question, so put them in your next request.